**I'm adapting the daily-brief quickstart and noticed America/New_York shows up twice in the deployment file. My guess is that the two mentions do different jobs. Is that right?**

Yes, they do. In the daily-brief quickstart from anthropics/claude-quickstarts, a scheduled deployment on Claude Managed Agents, the `timezone: America/New_York` field inside `schedule` controls when the run fires. The second mention is in the body of `deployment.md`, the text below the frontmatter that is sent as the first message of every run, and it tells the agent which zone to use for dates:

```text
The reader's time zone is America/New_York. Work out every date in that zone.
```

One setting governs the trigger and the other governs the agent's date calculations. If you move the brief to another zone, both places name a zone, so look at both.